**Why older usage stays under Chat or Cowork**

Historical usage in a Claude Team organization's reports does not move when members gain the new unified Claude experience, the merged form of chat and Cowork. A member's earlier chats are still listed under Chat, and earlier Cowork activity is still listed under Cowork. A review that spans the change therefore finds the member's history split at the day they first got access, with data from that day onward under Chat and Cowork unified.